**Q: I'm putting all our Claude Message Batch logic (building, waiting, reading) in one Rust module. Which SDK types do I bring into scope?**

These two imports from the Anthropic Rust SDK give you the batch types and the stop reason:

```rust
use anthropic::types::messages::StopReason;
use anthropic::types::messages::batches::{
    BatchCreateRequest, BatchCreateRequestParams, MessageBatchProcessingStatus, MessageBatchResult,
};
```

Each has a job in one phase. `BatchCreateRequestParams` and `BatchCreateRequest` build the requests. `MessageBatchProcessingStatus` supplies the `Ended` value that your polling loop compares against. `MessageBatchResult` is what you match on for each result line. `StopReason` lets you check why a successful message stopped, and it comes from `anthropic::types::messages`, one level above the `batches` module that holds the other four.